HIPAA-ready organizations are the exception when linked organizations share an acceptance of the terms for end-customer zero data retention (ZDR), meaning ZDR that a company offers to its own customers on Claude. With organizations linked in Anthropic's Verification Portal, an admin accepts once, in an organization on the Claude API. That acceptance extends to every linked organization set to **Customer use**, but a HIPAA-ready one isn't included.